`slack_grid_channel` is a block under `sources.instructions` and `sources.model` in the Anthropic Terraform provider's `anthropic_beta_claude_tag_slack_channel` resource, which covers a Slack channel set up for Claude Tag. Its one documented member is `slack`, a read-only nested attribute. The provider's reference page describes `slack` as "Slack's own identifiers for the channel under that other workspace."

```text
sources.instructions.slack_grid_channel.slack
sources.model.slack_grid_channel.slack
```